The Claude centralized management beta, available on Enterprise plans, has three limits. New child organizations, the individual Claude organizations under a company's parent organization, go through the account team, with no self-serve option. Invoicing doesn't change when the parent organization enrolls. Claude Platform organizations bought through the AWS or Azure marketplace can't join a parent organization.